**I'm pretty new to all this and not technical. My week is mostly client calls, then chasing things afterwards and writing up briefs. Is there anything in the Claude marketplace for someone like me, or is it all for programmers?**

There is a listing that matches your week closely. On the Plugins page of the Claude marketplace (claude.com/marketplace/plugins), one plugin is described this way: "Prep for client meetings, handle follow-up, and pull briefs together from the tools you already use." That description names three jobs: getting ready before a client meeting, dealing with the follow-up, and assembling briefs. It sits on the same page as developer-oriented entries, such as the plugins for CKEditor 5 and Val Town.